**When to choose a dedicated VM for Claude Code**

A dedicated virtual machine, which runs Claude Code on a full operating system with its own kernel, is the right choice in two situations. The first is a security policy that requires kernel-level separation between the agent and the host. The second is a set of compliance requirements that no host-level approach can meet. Expect high setup effort. A VM does not change what is sent to the model: prompts and the files Claude reads still go to the Anthropic API or your configured provider.